The description of a `create_*` tool is where SEP-2567 (created 2026-03-11) recommends that a Model Context Protocol (MCP) server state how long a handle's state lasts, for example "returns a basket_id; baskets expire after 24h idle". A handle is the ID the tool returns for use in later calls. Handles outlive connections by design, so "the state lasts until the connection closes" no longer applies. Placed in the description, the policy is visible to the model when it decides to create state. The recommendation is non-normative.